**`null`, a value, or nothing: fields in a refusal fallback entry**

A fallback entry tells the Claude SDKs' beta refusal fallback middleware how to change a refused request for one retry. A field with a value overrides the request's, `null` removes the field, and an omitted field keeps the request's value. Within `output_config`, each subfield follows those rules separately. Every entry is applied to the original request alone.

```json
{"model": "claude-opus-5", "speed": null}
```

This entry swaps the model and drops `speed`. On streaming requests, TypeScript, C#, Java and Ruby apply only `model` and `speed`.